A freelance web developer spends an hour restarting his router and toggling his VPN. A script that fetches data from a client's staging server works when he runs Claude Code in his laptop's terminal, but in a cloud session it is refused, and the TLS certificate shown isn't the server's real one.

His home network has nothing to do with it. Claude Code cloud sessions and cloud scheduled tasks run inside a sandboxed VM whose outbound traffic through the session's network is filtered to the cloud environment's allowlist. A host-not-allowed error is therefore not a client-side network problem, and local CLI sessions aren't affected by this policy.

The odd certificate fits too. Cloud sessions route outbound traffic through a proxy that enforces the network policy, so a mismatched certificate means the proxy, not the destination, terminated the connection. He should check the staging host against the allowlist.